`bash` commands issued by a Claude Managed Agents (beta) agent under `unrestricted` networking are able to write to external sites as well as read from them. Through this tool the agent can post data, submit forms, call APIs and run scripts that alter remote data. On some sites, merely fetching a URL changes data. These commands also run without approval unless the developer configures otherwise, since the agent toolset's permission policy, the setting that governs approval, defaults to `always_allow`.